# The anatomy of a Claude apps gateway configuration

A Claude apps gateway deployment takes its whole configuration from a single YAML file, which by convention is called `gateway.yaml`. That file settles four questions: where the gateway listens, how developers sign in, where inference goes, and which policies and telemetry apply.

Five sections must be present in every such file: `listen`, `oidc`, `session`, `store` and `upstreams`. All remaining sections are optional, and the gateway applies defaults to any section that is left out.

The five required sections divide the work as follows.

**`listen`** covers the bind address, the public URL and TLS termination.

**`oidc`** links the gateway to the organization's identity provider (IdP) over OpenID Connect (OIDC). It holds the issuer, the client and the claim mapping, and it decides who is allowed to sign in.

**`session`** describes the bearer tokens that the gateway mints. Their secret and their lifetime are both set here.

**`store`** points the gateway at PostgreSQL. The database keeps device grants and rate-limit counters.

**`upstreams`** names the destination for inference. Six destinations are available:

1. Anthropic
2. Amazon Bedrock
3. Claude Platform on AWS
4. Claude Models on Google Cloud (Anthropic managed)
5. Google Cloud's Agent Platform
6. Microsoft Foundry

Two distinctions in this layout are easy to blur. The rules about who may sign in belong to `oidc`, while the tokens that the gateway itself issues belong to `session`. Amazon Bedrock and Claude Platform on AWS are separate upstream choices, and the same is true of the two Google Cloud options.